Late on a Friday, Liam tries to finish one last task for his startup: switching on PR Steward, the Claude feature that watches GitHub pull requests. On the **Claude Ship** page at https://claude.ai/admin-settings/claude-ship he gets this message:

```
PR Steward can't be enabled right now: billing setup is temporarily unavailable
```

His first instinct is to go through the organization's spend limit and usage credits. The remedy for this message is simpler: try again in a few minutes.

Liam shouldn't confuse it with a similar comment that PR Steward can post on a pull request, `PR Steward hasn't started: billing for PR Steward isn't set up`. That comment calls for an Owner or Claude Ship admin to change a repository's **Steward** setting. The setup message on the **Claude Ship** page calls for a short wait and another attempt.